A grants coordinator asks Claude for a long summary, notices partway through that he attached the wrong report, and stops the reply. Later that day a different request fails with nothing written at all. He wonders which of the two cost him anything.

Claude for Government treats these cases differently. A response that he cancels or closes while it is still being written still counts against his allowance, so the stopped summary was charged.

The second request depends on why and when it failed. If a request fails because of a problem on the service side before Claude starts responding, the allowance it would have used is given back to him. That return is automatic, so he does not have to ask anyone for it.